**How far can the nightly job reach?**

Before approving an overnight issue-labeling job, Hana, an engineering lead, asks a simple question: what can this thing touch while nobody is watching?

For a Claude Code cloud scheduled task (a saved prompt that runs automatically in the cloud, in research preview), three settings determine the answer:

1. The repositories selected for the task.
2. The cloud environment's network access and variables.
3. The connectors included in the task.

Each of the three should be scoped to only what the task needs. For the labeling job, Hana has the developer select just the one repository whose issues are being sorted, use an environment with no network access or variables beyond what the work requires, and keep only the issue tracker connector. All connected connectors are included by default, so the unneeded ones have to be removed.